# Questions an approver might ask about escalation-flagger

The escalation-flagger skill in the commercial-legal plugin (GitHub repository anthropics/claude-for-legal) has Claude draft approval requests for contract issues. Someone who receives such a request may want to know how it was put together.

**What decides who approves an issue?**
The team's escalation matrix does. The skill expects a table whose columns show who can approve, the threshold, whom the issue escalates to and the channel used. Its sample has paralegal, counsel and GC tiers, but those only illustrate the layout; the working thresholds are in the team's own practice profile.

**What kinds of issue get routed?**
The skill distinguishes four. A dollar-threshold issue arises when contract value exceeds someone's approval authority. A term deviation is a term outside the playbook fallbacks, which someone more senior must decide whether to accept. An automatic trigger means that an always-escalate item appears. A business decision is not a legal call, so it goes to the business owner and not to legal leadership.

**Which playbook was the term measured against?**
The draft should say. Claude reads either `### Sales-side playbook` or `### Purchasing-side playbook`, whichever fits the deal, since the same term can be acceptable on one side and a hard no on the other. The skill has Claude note the side in the ask so that the approver knows which playbook was applied.

**Did matter-specific information shape the request?**
It can when matter workspaces are enabled. Claude then loads the active matter's `matter.md` for context and overrides and saves outputs under `~/.claude/plugins/config/claude-for-legal/commercial-legal/matters/<matter-slug>/`. Another matter's files are off limits unless `Cross-matter context` is `on`.